**`forceLoginOrgUUID` in the Claude Desktop policy**

`forceLoginOrgUUID` is a Claude Desktop policy key that restricts sign-in on a managed computer to one organization. Its value is the organization ID, which an Owner can copy from claude.ai admin settings at claude.ai/admin-settings/organization. After a member of that organization signs in, Claude Desktop switches them to the organization. Anyone else sees a page that reads "This account is not approved by your enterprise admin" and can only log out. The key appears in Anthropic's sample policy for Cowork (local mode) under the HIPAA configuration.